A developer's spreadsheet-cleanup agent runs on Claude Opus 4.5 through the Messages API. It never stops to reason after a tool returns, even when a file turns out to hold unexpected columns. The developer added the header `interleaved-thinking-2025-05-14` but left extended thinking off, and nothing changed.

Reasoning between tool calls is called interleaved thinking. Claude Opus 4.5 and Claude Haiku 4.5 do it under one combined condition: the request uses extended thinking, which is deprecated, and also carries the interleaved thinking beta. The header without extended thinking does not meet that condition, and extended thinking without the header does not meet it either.

The fix on Claude Opus 4.5 is to use both together. A developer who prefers to avoid a deprecated feature can move to a model such as Claude Opus 5.5, where interleaved thinking is part of adaptive thinking and on by default in the Messages API.